**Questions and answers about time buckets in Claude usage reports**

These answers cover `https://api.anthropic.com/v1/organizations/usage_report/messages`, the usage endpoint of the legacy Usage and Cost API. It is supported for Claude Console organizations and is not available to Claude Enterprise organizations. New integrations should use the Usage and Cost Analytics API (beta).

*What does the endpoint report?*
It tracks token consumption across the whole organization, with detailed breakdowns by model, workspace, and service tier.

*What is a bucket?*
A bucket is a fixed interval over which usage is aggregated. The `bucket_width` query parameter selects the interval, and it accepts three values: `1m`, `1h`, and `1d`.

*When are one-minute buckets the right choice?*
They are meant for minute-level analysis. The default limit is 60 buckets, one hour of data, and the maximum is 1,440 buckets, which equals 24 hours.

*Which width shows how traffic rises and falls over a day?*
Hourly buckets do, since `1h` is intended for daily patterns. A request is limited to 24 buckets by default and to 168 at most, which is seven days of hours.

*Can a full month be reported by day?*
Yes. The `1d` width is intended for weekly and monthly reports. Its default limit of 7 buckets covers a week, and its maximum of 31 buckets covers the longest month.

*Is there a weekly or five-minute width?*
No. The parameter takes only the three values above.

*What happens when a result is too large for one response?*
The endpoint paginates. When `has_more` is `true`, send the `next_page` value as `page` in the following request, and repeat until `has_more` is `false`.